Session creation fails with a 400, and the agent behind it won't take an ordinary update: in Claude Managed Agents, this pair of symptoms is a reason to read the names of the agent's stored custom tools, the tools that your application runs. One kind of update still goes through, namely one that sends `tools` without the offending entry. Updates replace `tools`, so resend the other tools along with their `permission_policy`. The entry to drop is any custom tool whose name begins with `ant__`.